Reading raw text files full of symbols frustrates a pet supply shop owner, and he wants his reorder plan in a form he can scan quickly.

The restock skill in Anthropic's Small Business plugin tells Claude to deliver the plan according to the owner's stored preference and never to default to a markdown file. Claude checks the `Output preference` setting in the `## Business context` block, following a shared style guide rule kept in `../../shared/artifact-style.md`.

The default is a visual artifact, an HTML page in the house style. An owner whose stored preference is "best for skill" also gets the visual artifact, because this output is a buy decision, not prose. The shop owner would receive a markdown file only if his stored preference were md.